**How long can a healthy Claude Sonnet 5.6 stream stay silent? Our proxy closes connections after 10 idle seconds.**

Ten seconds is too tight if the request uses structured outputs or strict tool use. In those streams, Claude Sonnet 5.6 delivers its output in larger pieces, and as much as 30 seconds can pass between one event and the next. A pause within that range doesn't mean that the stream has failed. Raise the proxy's idle timeout so that it tolerates a 30-second gap, and check for other short idle timeouts between your application and the Claude API, since any of them could cut off a response that is still in progress.